**Checking a Claude Code plugin before installing it**

Three questions can be answered before a plugin is installed in Claude Code. Its contents (commands, agents, skills, hooks and MCP/LSP servers) appeared on the Discover and Browse screens from 2.1.145 on May 19, 2026. Its last-updated time was added in 2.1.144, released the same day. Its projected context cost, as token estimates per turn and per invocation, came to the marketplace browse pane in 2.1.143 on May 15, 2026. All three are found under the `/plugin` command.